**How to sign out a Claude Enterprise member whose device was lost or stolen**

Prepare ahead of time by creating an Enterprise Admin API key with the `write:members` and `read:members` scopes. The sign-out capability of the Admin API is in beta.

1. **Close the identity provider path first.** Sign the person out of your identity provider, or disable their account there. If you skip this, the holder of the device can get back into Claude through the device's identity provider session or through the person's mailbox.

2. **Find the member.** With the Python SDK, search by email address:

   ```python
   client = anthropic.Anthropic()

   users = client.organization.users.list(email="jane@example.com")

   for user in users:
       print(f"{user.id}: {user.email} ({user.role})")
   ```

   The match accepts variants of the same address, so confirm that the result is the person you mean.

3. **Send the sign-out.** Call `POST /v1/organizations/users/{user_id}/sign_out` with the `id` you found.

4. **Handle errors.** On a 503, repeat the request until you receive a 200. A 400 with `cannot_sign_out_primary_owner` is the other response to watch for.

5. **Look for later sign-ins.** Check the audit log export or the Activity Feed for a sign-in that happened after your first request. If one appears, or if the person was signing in to an app such as Claude Code, wait 5 minutes and send the request again. Warn the member beforehand, since the second request also ends sessions they have opened in the meantime.

6. **Verify.** Confirm that the sign-out was recorded, and review what the request does not end.